In-house counsel reviewing a portfolio of matters may want a briefing on one of them, which is a different job from creating, switching or archiving workspaces. The litigation-legal plugin in Anthropic's claude-for-legal repository splits the two: `/litigation-legal:matter-workspace` handles workspace management, while the briefing comes from its own command, used without any subcommand:

```
/litigation-legal:matter-briefing [slug]
```